**I'm porting a working compaction loop from the Claude API to bedrock-runtime. What changes in how I opt in?**

Two things are specific to Amazon Bedrock (bedrock-runtime): the API you call and the place you put the beta. Keep-tail compaction, which replaces older turns with a summary while resending the latest turns word for word, is available there in beta through the InvokeModel API. The beta value is the same string you use on the Claude API, `compact-2026-09-04`, but on bedrock-runtime it travels in the request body. Include it on the request that produces the summary and on the request that continues from the summary. Confirm your model before porting, too: Claude Mythos 5 and Claude Mythos Preview support the feature on the Claude API but aren't listed for bedrock-runtime.